**Prompt length and prompt wording: two levers in Claude API latency work**

Developers who want a faster Claude API application often say they will "work on the prompt". That phrase covers two different jobs, and the `/claude-api latency-optimize` workflow files them under separate levers, meaning separate kinds of change that act on the wait.

The first job is making the prompt shorter or cleaner, which belongs to the input-tokens lever. The analysis asks what the prompt holds, what could be removed, and which part of the wait a shorter prompt actually moves. When the text of the prompt is itself the lever, the `/claude-api prompt-audit` subcommand is the tool for reviewing it. Its pattern tables and its keep list are the reference for identifying instructions that are dated, that repeat, or that contradict one another.

The second job is changing the wording after the model and effort level have been settled, which belongs to the output-tokens lever. Wording shortens the wait in some places and has no reach in others, so the work starts by establishing which case applies to the code at hand. The matching tool is `/claude-api hillclimb` with the goal "Cut latency", which tries alternative wordings against the project's eval. It needs a runnable eval. A project without one is offered `/claude-api build-eval` first.

One standard of evidence applies to every latency change, and a trimmed prompt gets no exemption from it. An edit that shortens or cleans a prompt remains a proposal until two results exist for that workload: the eval shows that quality held, and a measurement shows that the wait fell. Deleting a duplicated paragraph may look harmless, but the eval decides whether answers changed.